**Q: Failed and refused requests in Claude Code telemetry: how do I tell which part of the tool sent them, and whether fast mode was on?**

Two attributes answer that, and both appear on the OpenTelemetry events `claude_code.api_error` (a request to Claude failed) and `claude_code.api_refusal` (a request returned `stop_reason: "refusal"`).

- `query_source` names the subsystem that issued the request. Example values are `"repl_main_thread"`, `"compact"`, and `"agent:custom"`, which marks a user-defined subagent.
- `speed` is `"fast"` if fast mode was active for the request and `"normal"` otherwise.

For instance, filtering on `query_source` equal to `"agent:custom"` isolates the errors and refusals that came from subagents your users defined themselves.